A support engineer at a tutoring company gets a ticket: the team added permission to send Zoom chat messages last week, new users can post, but a long-time user's attempts fail with this message:

```
Invalid access token, does not contain scopes
```

The Zoom plugin's Team Chat OAuth setup example, in the anthropics/knowledge-work-plugins repository, gives two causes for this Zoom error. Either scopes (the permissions an app requests) are missing on the app, or the user did not re-consent after a scope change.

That gives the engineer two checks. The first is whether the app has the scopes it needs; the typical ones for the Zoom Team Chat API are `chat_message:write` and `chat_channel:read`. The second is whether this user has consented again since the scopes changed. Because new users succeed here, the second cause fits, and the long-time user should go through the Zoom consent screen again.